**Q: If a long migration run stops halfway, how does it know where to pick up?**

It checks the disk. In step 3 (translate everything) of Anthropic's code migration process for Claude Code, published July 16, 2026, the work queue should be mechanical. A batch script decides what is done by checking whether the translated file exists on disk. It then slices the pending files into batches for the implementer agents, the agents that write the translations.

Because the queue is rebuilt from disk every time, the migration is, in Anthropic's words, "resumable by construction."